A game studio has a Claude Managed Agents session generate quest dialogue with several child threads, under a budget that caps spending. When the cap is hit, the build tool should print what the work cost. The developer listened on the child threads' streams, saw no cost there, and added a separate request after every pause.

That request is unnecessary. The `session.usage` event, which carries the session's cumulative totals including `list_cost`, appears on the session stream (`GET /v1/sessions/{id}/events/stream`) and in the events list (`GET /v1/sessions/{id}/events`). Child threads' own streams do not carry it, which explains the gap.

The build tool should read the session stream. At the cap, `session.usage` always arrives immediately before `session.status_idle` with `stop_reason: budget_reached`. The tool can keep the latest `session.usage` event and print its `list_cost` when that idle event arrives, with no extra fetch.